**Demo profiles: Archil and NVIDIA OpenShell sandboxes for Claude Managed Agents**

Anthropic's claude-quickstarts repository keeps its demos of running Managed Agents sessions on developer-controlled infrastructure in `managed-agents/self-hosted-sandboxes`. Five of them are webhook-started (`cloudflare-containers`, `cloudflare-worker`, `daytona`, `modal`, `vercel`), and four poll a work queue (`docker`, `docker-memory`, `archil`, `openshell`). The first two pollers use plain Docker containers; the other two are profiled here, along with an extension.

**`archil/`**
- Sandbox: an Archil persistent sandbox per session, which is a microVM created through the Archil Python SDK.
- Host: the `ant` CLI poller with a Python `on-work.py`.
- Data: a 70 GB SEC EDGAR data set, mounted as a shared disk that every sandbox reads.
- Writes: each sandbox checks out its own `reports/<session>/` directory, so many analyst sessions run in parallel against one copy of the data.

**`openshell/`**
- Sandbox: one NVIDIA OpenShell sandbox per session.
- Policy: `policy.yaml` holds a filesystem allowlist and one network rule, six routes on `api.anthropic.com`.
- Software: the `ant` CLI runs on both sides, with no SDK worker.
- Credential: `ant beta:worker run` takes the per-session token from stdin through `--work-secret-file`, so the environment key used for polling never enters a sandbox.

**`openshell-policy/`**
- Basis: it builds on `openshell/` through that demo's policy hook.
- Access: each kind of agent gets a ceiling that a person signs, starts with the least access, and grows, promotes and shrinks its network rules. OpenShell's prover decides every change.
- Additions: it brings a kill switch, a ledger of every policy decision, and a record of the connections OpenShell allowed and denied.